A frontend developer named Marcus has configured his project to write its compiled files to a folder with a custom name. He wants to know whether the preview deployment will still find them when he uses the pipeline in the archived anthropics/riv2025-long-horizon-coding-agent-demo repository.

The place to deal with this is the top-level `<build_output>` section of `prompts/BUILD_PLAN_TEMPLATE.md`, the template for a new project's `BUILD_PLAN.md`. It asks for three things: the build command (for example "npm run build"), the output directory (for example "dist/"), and what the output should contain (index.html, JS bundles, assets).

Its CI/CD note explains why the directory matters. The `deploy-preview.yml` workflow, which deploys the frontend to S3 and CloudFront, looks for `dist/` in workspace subdirectories. Because Marcus's folder is different, he should note it in `<build_output>`. The template's technology stack notes add that the find pattern in that workflow should be updated.